Each removal of a project in the new projects experience, or of one of its files, is charged twice by the Compliance API. `DELETE /v1/compliance/apps/projects/{project_id}` and `DELETE /v1/compliance/apps/chats/files/{claude_file_id}` use the shared rate limit, which spans every `/v1/compliance/*` endpoint. For those projects and files they also use a separate allowance keyed to the parent organization, called the delete budget. Exhausting it returns a 429; back off exponentially if that repeats.